**Long-lived child processes and scroll position for Claude Code mods**

Authors of mods for Claude Code got two new capabilities in version 2.1.336. A mod that needs to know whether the fullscreen transcript is scrolled away from the bottom can check `view.isScrolledBack`. When the need is instead to keep hold of a child process that lives for a long time, the name to use is `$.process.open`.